**Q: What does my cluster's networking need for the egress lockdown in the Claude Agent SDK Kubernetes hosting cookbook to actually work?**

It needs a CNI, the cluster's container networking plugin, that enforces `NetworkPolicy`. The cookbook lists Cilium, Calico, GKE Dataplane V2, and EKS with the VPC CNI policy add-on. The lockdown is the rule that limits agent pods' outbound traffic to the egress proxy and DNS, and it only works when the CNI honors that rule. On a CNI that ignores `NetworkPolicy`, agent pods can reach the internet. Kind's default CNI, kindnet, is one that doesn't enforce it, which is why the local quickstart installs Calico.